# Embedded Client Secret Versus PKCE in a Public Zoom App

A mobile app or single-page app (SPA) using Zoom OAuth receives an authorization code and exchanges it for tokens. The PKCE guide in the Zoom partner-built plugin, published in Anthropic's `anthropics/knowledge-work-plugins` repository, describes two ways such an app might protect that exchange, and they fare differently when the code is intercepted.

## With a client secret embedded in the app

The guide calls this approach insecure. Mobile and SPA code can be decompiled or inspected by anyone, so a secret written into it can be found. The attack has three steps: extract the secret from the app, intercept the authorization code, and exchange the code for tokens with the stolen secret.

## With PKCE (Proof Key for Code Exchange)

Here the app relies on a random secret of its own making, the `code_verifier`, and Zoom holds the SHA256 hash of it, the `code_challenge`. At token exchange the app sends `POST /oauth/token` with `code` and the original `code_verifier` as proof of possession. Zoom returns tokens after confirming that `SHA256(code_verifier)` equals the stored `code_challenge`.

## What happens to a stolen code

In the first design, the attacker holds both the code and the secret and can complete the exchange. In the second, the Zoom OAuth server turns the attacker away, since the attacker does not have the verifier and has no way to generate a matching one. The guide's summary is that PKCE prevents authorization code interception attacks, and that it does so without requiring a client secret.